**We're stuck on Java 17. The Anthropic Java SDK example for blocking callbacks uses virtual threads. What should we use?**

Use `Executors.newCachedThreadPool()`. Virtual threads need Java 21 or later, and the cached pool is the choice for earlier versions. Pass it to the `completionExecutor` builder method, available in the latest version of the SDK, which sets the executor that runs callbacks chained onto async calls:

```java
AnthropicClientAsync client = AnthropicOkHttpClientAsync.builder()
    .fromEnv()
    .completionExecutor(Executors.newCachedThreadPool())
    .build();
```

After moving to Java 21 or later, you can swap in `Executors.newVirtualThreadPerTaskExecutor()`. A custom executor matters when callbacks block, for example on a database query, because the default one has up to 64 threads. Keep this executor exclusive to the client, since closing the client shuts down an `ExecutorService`.